A purchasing assistant for a restaurant group reorders supplies on two wholesalers' websites. Its developer wants the agent to stay on those sites, and he wants a say before certain actions go through. So far he has only written these wishes into the prompt.

The browser and computer toolsets in the Anthropic Python and TypeScript SDKs, currently in beta, accept checks that the developer configures. One is a URL policy for `navigate`, which fits the goal of limiting where the agent goes. Another is an approval callback, which fits the goal of approving actions.

The SDK runs these checks before a call reaches the driver, the component that operates the browser or desktop. A call is forwarded to the driver only when it passes the configured checks, so the rules are applied in the SDK layer between Claude and the browser.